**Connecting Claude to a database, API, or external tool in VS Code**

Claude reaches external tools, databases, and APIs from the Claude Code VS Code extension through a Model Context Protocol (MCP) server. The transport depends on what you have: a local command uses stdio, and a URL uses HTTP. Besides that command or URL, the form asks for a name and a scope. Open it by typing `/mcp` in the prompt box and clicking **Add server**, then submit with the **Add server** button at the bottom. To verify, begin a new conversation and run `/mcp` once more; the server should show **Connected**.